**Surely one organization-wide `not_available` beats any group rule in the Claude Enterprise Plugins API? And if not, can I send all the writes at once?**

No to both. A group's installation setting overrides the organization-wide value for that group's members. To withhold an organization-owned plugin from everyone:

1. Set the organization-wide installation setting to `not_available`. A plugin that was inheriting its marketplace's default gets its own setting.
2. Call `GET /v1/organizations/plugins/{plugin_id}/installation_settings`, then remove each group setting it lists or set it to `not_available`.

Send the writes one after another, never in parallel. Unlike a delete, this is reversible: removing the organization-wide setting returns the plugin to the marketplace default. One exception remains, because a plugin that is already in a Claude Tag Bundle keeps loading there.